Two problems face a TypeScript client that runs custom tools for a Claude Managed Agents session. Several tool calls may need answers at the same time, and sending an event such as `user.custom_tool_result` or `user.tool_confirmation` may fail. The simple streaming example stops when a send fails. Answering calls in parallel and retrying failed sends are both built into the reference custom tool loop, which uses the SDK's beta sessions API.